Investigators and sponsors both carry safety reporting duties in a clinical trial, but a sponsor's additional regulatory responsibilities should be written into relevant standard operating procedures (SOPs), because the protocol template covering adverse event reporting leaves them undescribed. Its reporting guidance is aimed at the investigator's side, for ordinary adverse events in Section 8.3.5 and for serious ones in Section 8.3.6. The document is FDA-Clinical-Protocol-Template.md, the NIH/FDA template shipped with the clinical-trial-protocol skill in the anthropics/healthcare repository on GitHub.